**Decision guide: routing MCP traffic at a gateway**

This guide is for operators of load balancers, proxies and web application firewalls (WAFs) placed in front of Model Context Protocol (MCP) servers. It follows SEP-2243, the Streamable HTTP header proposal created 2026-02-04, which is now Final and held as a historical record. The current MCP specification governs actual requirements.

**Should rules match on the URL path or on headers?** On headers. SEP-2243 mirrors request data into headers such as `Mcp-Method` and `Mcp-Name` so that infrastructure can route without parsing the body, and it judged that benefit greater than the added complexity in some web frameworks. Path routing was rejected because every existing MCP server would have needed a major update and possibly two sets of endpoints, while headers take minimal client-side change. Headers also work with all widely used load balancers, leave the endpoint structure intact, and ease support for several MCP versions. They carry `/`, `?` and `#` without URL encoding and escape URL length limits.

**Can a policy trust the mirrored values?** Only conditionally. An intermediary that enforces policy from these headers, for example routing or rate-limiting by tenant, SHOULD check `MCP-Protocol-Version`:

| `MCP-Protocol-Version` | Recommended action |
| - | - |
| A version that requires header–body validation | The check is satisfied |
| An older version | SHOULD reject |
| Header absent | SHOULD reject |

In the last two cases the header values are unvalidated, so rejecting is preferred to trusting them.

**What should a rejection for failed validation look like?** An intermediary MUST return an appropriate HTTP error status, such as `400 Bad Request`. A JSON-RPC error body is not required of it. That obligation belongs to MCP servers.